**Per-user overrides in the Spend Limits API**

Claude Enterprise organizations can cap how much each member spends in a month. A member's cap can be inherited from a seat-tier, group, or organization default, and an admin can replace the inherited value for one person with a per-user override. The Spend Limits API manages these overrides. It needs an Enterprise Admin API key and is not available to Claude Platform (Claude Console) organizations.

An override is written with `POST /v1/organizations/spend_limits`, which requires the `write:spend_limits` scope. The call is an upsert keyed on the pair `(scope, period)`. When the user already has a limit for that period, the new value overwrites it in place.

```python
client = anthropic.Anthropic()

spend_limit = client.beta.organization.spend_limits.set(
    scope={"type": "user", "user_id": "user_01AbCdEfGh"}, amount="75000"
)
```

In this Python SDK call, `amount` is a string in minor units of the organization's billing currency. For USD that means cents, so `"75000"` is $750.00.

Only `scope.type: "user"` is accepted. The broader defaults for seat tiers, groups, and the whole organization are configured in claude.ai settings.

The response describes the stored row:

```json
{
  "type": "spend_limit",
  "id": "spl_01RsTuVwXyZaBcDeFgHiJk",
  "created_at": "2026-05-11T10:02:44Z",
  "updated_at": "2026-05-11T10:02:44Z",
  "scope": { "type": "user", "user_id": "user_01AbCdEfGh" },
  "amount": "75000",
  "currency": "USD",
  "period": "monthly"
}
```

The `spl_` identifier in `id` is the value that the endpoints for retrieving and deleting a spend limit take in their path.